Matching a task to a Claude effort level starts with what the task needs. A subagent or other simple job where speed and cost dominate points to `low`, which saves significant tokens with some loss of capability. Agentic work that must weigh speed, cost and performance together fits `medium`. Complex reasoning or a hard coding problem calls for `high`. Above those sit `xhigh` and `max`, completing the five values of the effort parameter. Where a model has its own recommended levels, follow them instead.